**Does sharing an artifact expose the files from my chat?**

*So I uploaded a few spreadsheets and a draft memo to a Claude chat, and Claude built me a nice summary artifact from them. I'd like to pass it around my department (we're on Enterprise). I figure people just get the finished artifact and not my uploads, right?*

They get more than the artifact. On Claude Team and Enterprise plans, sharing an artifact that was made in a chat also gives viewers access to that chat's attachments and files. Your spreadsheets and the draft memo would be available to the colleagues who can open the link. Before you click "Share" and then "Share & copy link," go through what's attached to the chat and check for any sensitive documents.